Developers who want to build, test, and distribute iOS, Android, Flutter, or React Native apps from their AI assistant can find a plugin for that purpose in the Claude marketplace on claude.com. It handles the setup and management of mobile CI/CD, meaning continuous integration and continuous delivery, on the Bitrise platform. The plugin is listed under the name Bitrise MCP.